A backend engineer at a logistics firm has been asked to write a small internal wrapper for handling documents with Claude. Before sketching the class, she wants to know how many methods it needs. The beta Files API of the Claude API has five operations, and every one of them sits under the `/v1/files` path:

```
POST   /v1/files                     Upload File
GET    /v1/files                     List Files
GET    /v1/files/{file_id}/content   Download File
GET    /v1/files/{file_id}           Get File Metadata
DELETE /v1/files/{file_id}           Delete File
```

Five methods therefore cover the whole API. Upload File and List Files use the bare path and differ only in the HTTP method. The other three address a single file, so each of those wrapper methods takes the file's ID and puts it in place of `{file_id}`. She marks the wrapper as depending on a beta API.